Screenshots of the AWS console were what a developer at a property-management software company planned to email Anthropic as evidence that the account calling Claude was theirs. Claude Platform has a built-in proof for this, the linked cloud account, which works for an AWS account, Google Cloud project, or Azure subscription.

Linking takes three moves. Someone from the organization enters the account's ID in the Verification Portal, the place where organizations request Anthropic's programs. An admin of the account then runs a short setup inside the cloud. Finally, the portal checks the result. The proof lies in the middle step: only a person who administers the account can run the setup, so a passing check shows Anthropic that the account belongs to the organization. If this developer lacks admin rights on the AWS account, a colleague who has them must run the setup.